On a train with patchy signal, a site reliability engineer named Viktor is linking his monitoring service to his claude.ai account. His terminal shows `Couldn't check with claude.ai` while he works through the browser steps.

Viktor ran Claude Code's `claude mcp add --web`, which adds a remote MCP (Model Context Protocol) server as a claude.ai connector and checks claude.ai until it is connected. After this message the command continues and keeps trying, unless the message starts with `Stopped waiting`. If it keeps failing, he checks his network or signs in again, then reruns the command:

```bash
claude auth login
```

The message `Claude Code can't read your claude.ai connectors, so it won't check again` behaves differently. The command continues but stops checking, so he presses Enter to retry. If that fails too, he runs `claude auth login` and then runs the `--web` command again.